**`GET /v1/compliance/transparency_log/checkpoint`**

`GET /v1/compliance/transparency_log/checkpoint` is the Compliance API endpoint that returns the latest signed checkpoint of an organization's Access Transparency transparency log. A checkpoint is a short signed statement that commits to every log entry so far through a Merkle tree hash. The log is in beta and belongs to Access Transparency, which is available to eligible customers. The request carries a Compliance Access Key in `x-api-key`, plus the `anthropic-version` header:

```bash
curl --fail-with-body -sS \
  "https://api.anthropic.com/v1/compliance/transparency_log/checkpoint" \
  -H "x-api-key: $ANTHROPIC_COMPLIANCE_ACCESS_KEY" \
  -H "anthropic-version: 2026-10-21"
```